**Q: Could I run a Claude model first, skim its outputs, and save the good-looking ones as the answer key for my eval?**

Reverse the order. Claude Academy's Introduction to Evals course says to write each expected answer yourself, working from the input itself, before any model runs. It compares this to a teacher who writes the exam and its answer key before anyone takes it.

A case is an input plus its expected answer, and cases whose expected answers a person has written down are called a labeled set. The code grader compares the models' answers against that set. For a report-extraction prompt, you would read each report and record values such as the project ID and schedule status yourself.